Two options exist for admins who want to limit what Claude does in their WorkOS workspace: switching the integration off, or restricting it to read-only use. A further limit holds at all times, because access never extends past what the user's role permits. These controls apply to the official WorkOS connector, listed in the Claude marketplace.